A Claude API external key config that no workspace uses for encryption is inert, plays no part in the encryption path, and can be deleted. Archiving a workspace does not free the config, because the archived data stays encrypted under it, whereas deleted workspaces are not counted. Whether a config is in use by a live or archived workspace shows in the `ExternalKey` object's `attachment` field, whose `type` reads `"attached"` when it is and `"unattached"` otherwise.

```json
"attachment": { "type": "unattached" }
```